An agency account lead has two jobs this week: a first video with a new presenter and a new water bottle, and a repeat video with a presenter who has always rendered cleanly. Should both be built the same way? The QuickDesign skill, in the anthropics/claude-plugins-community repository, says neither of its two product paths is universally right. Banana edit pre-stage renders the avatar and product as one image before Seedance R2V; direct multi-ref R2V passes them as separate references and lets the video model combine them.

For first-time UGC with a new avatar and a new product, the skill calls the pre-stage the safer default. For repeat work where the avatar's identity is known to render cleanly, direct multi-ref R2V is fine. In either case Claude states the chosen path in the plan summary so the lead can flip it before generation.